Before requesting a cancellation of order O1, Claude made three checks in writing: which tool fit the request (`cancel_order`), what that tool required (`order_id`), and whether the user had provided it ("O1" was in the message). This reasoning appears in the sample output printed in the Claude Cookbook recipe "Creating a customer service agent with client-side tools" from April 3, 2024, whose Python code uses the `anthropic` SDK with `claude-opus-5-5`. It sat in a block of type `text`, placed ahead of the `tool_use` block, and was enclosed in `<thinking>` tags.